**One profile for each workspace**

A freelance developer maintains a pharmacy's FAQ bot and has just taken on a climbing gym's class planner, which lives in a different Claude Console workspace. Her existing browser sign-in for the `ant` CLI can't see the gym's resources.

That is expected: the token from an interactive `ant auth login` is scoped to one workspace at most. To work in several, she signs in to each under its own named profile, the unit under which the CLI stores a sign-in.

```bash
ant auth login --profile other-ws
ant profile activate default
```

The first command creates the profile. She picks the gym's workspace in the browser, or adds `--workspace-id wrkspc_01...` to skip the picker. The second command matters because the sign-in made `other-ws` the active profile. Without switching back, later commands that name no profile would use `other-ws`. `ant auth status` confirms the active profile and workspace.